Parametric-knowledge leakage is the fourth failure mode cataloged by Anthropic's clinical-note-extract skill in the anthropics/healthcare GitHub repository. It describes a model that has been told to "extract only what the note says" and still applies its own clinical knowledge. The catalog gives three forms: correcting a wrong drug indication, filling in a normal range, and inferring a diagnosis from findings. The rule that prevents it is Rule 3, summarized as "extract, don't know".